After closing, an integration manager hopes to move the acquired company's supplier agreements over to another company in the group. His question for the deal lawyers is which agreements the target is allowed to hand over, and on what conditions.

In Anthropic's claude-for-legal repository, the corporate-legal plugin's tabular-review skill answers this through the `assignment` column of its "M&A Diligence — Standard" schema. The column asks whether the target can assign the agreement and what restrictions apply.

```yaml
- id: assignment
  label: "Assignment"
  type: classify
  options: [silent, consent_required, consent_not_unreasonably_withheld, freely_assignable, assignable_to_affiliates, non_assignable]
  prompt: "Can the target assign this agreement? What restrictions apply?"
```

Each contract falls under one of six values: silent, consent_required, consent_not_unreasonably_withheld, freely_assignable, assignable_to_affiliates or non_assignable. For his plan, `assignable_to_affiliates` and `freely_assignable` stand apart from the rows that need consent or bar assignment.